**How long can the `nonce` be for signing in with Claude, and what happens to it after I send it?**

The limit is 512 characters. In an authorization request for signing in with Claude (a beta feature), `nonce` is a random value that your app generates, and `auth.claude.com` hands it back inside the ID token. The parameter is recommended, not required. Sending one comes with an obligation, though: check it. Hold on to the value when you build the request, and once the ID token arrives, compare the `nonce` it carries with the one you sent. Don't include a `nonce` and then ignore the returned value.